One shared helper builds every tool result in a wedding-venue scouting app on `claude-fable-5-1`. For convenience it attaches the open-tab list to everything: failed clicks, a custom calendar tool's replies, and occasionally twice to the same result.

The browser use tool (`browser_toolset_20260801`) restricts where tab state may go. That state travels in a `browser_state` content block, and three placement rules apply. The block belongs only on results that answer a call to one of the browser toolset's members, so the calendar tool's replies can't carry it. A single `tool_result` holds it at most once. A result marked `is_error: true` never includes it.

The helper also needs no placeholder for quiet moments. When there is no tab state to report, it omits the block altogether.